**Team memo: retiring the opening-brace prefill in our recipe importer**

Our TypeScript importer on Claude Opus 4.5 gets JSON by ending each request with an assistant turn that holds `{`. That technique is called prefill, and Claude Opus 5.6 refuses it with a 400 error, a break that Claude Opus 4.1 users share. The replacements are system prompt instructions or structured outputs, where the API holds the response to a JSON schema. We are choosing structured outputs.

**Request changes**

- Drop the trailing assistant turn.
- Drop `temperature`. Claude Opus 5.6 can return a 400 error for `temperature`, `top_p` or `top_k` even at default values, which also affects code from Claude Opus 4.6 and 4.1. Guidance on the model's behavior moves into the prompt.
- Clean the schema. Most keywords outside JSON Schema cause a 400 error with structured outputs or strict tool use. Our `cuisine` field uses `nullable`, which becomes:

```json
{ "anyOf": [{ "type": "string" }, { "type": "null" }] }
```

**Response changes**

- Parse the last `text` block, after confirming the stop reason is `end_turn`. Claude Opus 5.6 can leave unfinished JSON in an earlier block.
- Put a catch around `client.messages.parse()`, which can raise a JSON error in TypeScript, as it can in Python.
- Rewrite the CSV exporter, which relies on field position. Optional fields can arrive in any order, so it must read by key. The same goes for every field of a strict tool's input if we add tools later.

**Transport changes**

- Retry on 429 and 529, since the API can return them during compilation of a JSON output schema.
- For the streamed preview, raise the short idle timeout. Output comes in larger pieces, with as much as 30 seconds between events.